Custom tools for a Claude Managed Agents client in Python should tolerate being executed twice for one call. If the process dies partway through a tool's work, that tool is started over once the process comes back. This repeat execution is a property of the reference custom tool loop, the async pattern meant for clients that must survive restarts.